**Q: I have an eval checking that my Claude API agent runs a search whenever it needs one. After tuning it hits 100%, but now it seems to search for everything. What did I miss?**

The eval covers only one direction. If every case asks "does the agent search when it should," an agent that always searches gets a perfect score. One-sided evals produce one-sided optimisation, so your tuning was rewarded for searching more.

Add cases for "does the agent not search when it shouldn't," where the passing behaviour is to answer without searching. This is called both-directions coverage. Apply it to refusals, tool use and escalation as well: each needs cases where the action is right and cases where holding back is right.